Tool search, a server-side tool on Claude Platform, changes when tool definitions enter Claude's context window. Without it, every definition is loaded before the conversation begins. With it, Claude 4.5 and later models look through the developer's tool catalog during the request and pull in only the definitions that the task calls for. This on-demand discovery is what makes catalogs of hundreds or thousands of tools workable in a single Claude API integration.